A retail group has several Claude organizations under one parent. Its platform engineer is writing an administration script for all of them and discovers that a newly created Admin API key covers just one organization.

That is the expected scope: new Admin API keys from claude.ai and from the Claude Console cover a single organization. Keys that already existed keep their access.

Centralized Management, out of beta since December 8, 2026, provides a key with wider reach. Two conditions apply: the parent organization must be enrolled, and it must include a Claude Enterprise organization. Once both hold, you can create Admin API keys at admin.claude.com that work across all of the parent's organizations. The engineer confirms those conditions, creates the key at that address, and uses it in the script in place of a separate key per organization.